The repository of a crossword-generation tool keeps gaining files like `try_grid.py` after agent sessions, and its owner is considering forbidding the agent from creating files at all.

Cleanup serves her better than a ban. Claude's latest models sometimes create new files for testing and iteration, particularly when working with code, and use them, Python scripts especially, as a temporary scratchpad before saving the final output. That habit can improve outcomes, particularly in agentic coding. Anthropic's prompting guidance for Claude 4.6 and later models and Claude Haiku 4.5 offers this instruction for developers who prefer fewer leftovers:

```text
If you create any temporary new files, scripts, or helper files for iteration, clean up
these files by removing them at the end of the task.
```

Added to the agent's prompt, it leaves Claude free to try grid layouts in scratch scripts while working and tells it to remove them when the task ends.